**Q: I get that my prompt is turned into numbers. Does Claude's reply come out as plain text, though?**

The reply starts out as numbers too. A language model such as Claude produces its output as a list of token IDs, the same form its input takes. A token is a chunk of text, such as a word or part of a word, with a numerical ID attached. Going in, your text is split into chunks and converted to IDs before the model processes it. Coming out, the process runs in reverse: each ID the model produced is decoded into the chunk of text it stands for, and those chunks together form the reply you read.